**I'm new to this. A labmate told me Claude Science only works on the one machine you set it up on. I bounce between a desktop at the bench and my phone on the train, so is that going to be a problem?**

Your labmate is describing the old Claude Science desktop app, which has since closed. That app was used on the computer or server where it was installed. Claude Science now lives inside Claude, and it works on the web, on desktop, and on mobile. Your chats and projects are the same on each of them, so an analysis you begin at the bench desktop is there in the same chat when you open Claude on your phone.